On a federal application, a single invented sentence can expose an organization legally, according to the drafting reference of Anthropic's grant-rfp-writer skill (Small Business plugin). The certification page declares the submission true and complete, and the False Claims Act attaches consequences to false statements, so fabrication there is more than a style problem. For this reason the skill forbids Claude from making up partnerships, financials, program outcomes, staff credentials, or past performance in a grant or proposal response. It names this rule "the honesty line."